A fixed fleet of Claude Code self-hosted runners, the processes running cloud sessions on your hosts, can be watched for shrinkage by counting the runners that are registered and scraped, then comparing the count with a floor:

```
(count(claude_code_self_hosted_runner_info{namespace="claude-runners"}) or vector(0)) < 2
```

After `for: 10m` below the floor, Prometheus raises the `critical` alert `ClaudeRunnersBelowFloor`. Skip this rule for on-demand runners, whose number tracks demand and would trip it during every quiet period. Self-hosted environments are a public beta for Team and Enterprise plans.